"Does this Claude model support vision?" "How large is its context window?" "Which models offer effort or thinking?" Questions of this kind have a programmatic answer on Claude Platform. So does the related need of an application that wants to pick its model while it runs, based on the features a job requires. In each case the tool to reach for is the Models API, which reports live capability data for Claude models.